A sailing app computes multi-day weather routes on a separate server, and its developer wants Claude to pause until a route is ready. She starts drafting her own pause tool and wonders what to call it.

The Claude Messages API already defines one as part of async tools, the feature that lets an application answer a slow custom tool call with a `status: "running"` result and deliver the outcome later. It is the wait tool, declared as one more entry in the `tools` array beside her routing tool:

```json
{ "type": "wait_20261101", "name": "wait", "max_wait_seconds": 600 }
```

Two values are fixed: `type` is always `wait_20261101`, and `name` is always `wait`. `max_wait_seconds` is optional. No beta header of its own is needed, but the model must be Claude Opus 4.8 or newer, for example `claude-opus-5-6`. On an older model, a request containing this entry returns a 400 error.